**Q: Is there somewhere Claude Community Ambassadors talk to each other? I'd hate to be figuring everything out alone in my city.**

Yes. Claude Community Ambassadors join a private Slack that includes fellow Ambassadors and members of the Anthropic team. Ambassadors use it to share what is working in their city, so an organizer in one place can hear how events are going elsewhere. The Slack is also where Ambassadors help shape how the program itself grows. Joining it is one of the onboarding steps: after signing the Ambassador Agreement, a new Ambassador joins the private Slack and begins planning a first event.